**The Runs on menu vanished from my new session in the Claude Desktop Code tab. I'm on the layout with the prompt box in the middle. How do I get it back?**

Go through the folder menu, the first control under the centered prompt box, and switch away from the environment you selected. That brings back **Runs on**, the menu that sets where Claude runs.

What you select depends on your goal. To run on your computer or in the cloud, click **Open a folder** and choose a folder. To run on an SSH machine or a WSL distribution, select its name under **Environments > Other machines**.